**Preparing a Claude Code cloud session before it starts**

New cloud sessions often need dependencies installed, settings configured and environment variables defined before work begins. Claude Code cloud sessions and Claude Desktop handle this with a setup script, which you add and which then executes ahead of every new cloud session. Resumed sessions are different, because resuming skips the script, so only fresh sessions trigger it.